**Don't I have to send the "failed" results to the API when I shut down my async tool loop?**

*I assumed ending a background call meant one last request so Claude hears about it.*

No last request is needed. In Anthropic's async tool loop tutorial for the Claude Messages API (Python version), the cleanup that ends running calls makes no API request. It only writes results into the local `messages` list: final results that were never sent, plus a `failed` result for each call it stopped. The tutorial program then exits and throws `messages` away.

Those results become useful when your application saves the conversation and sends it again later. If you plan to resume, save `messages` immediately after the cleanup has ended the calls, and do so even when the loop stopped because of a failure.